**Reference versus `id` for an async call**

An async call on the Claude Messages API, one first answered with `status: "running"`, has both an `id` and a short reference, and they are different things. The reference comes from text that the API adds to async tool results, and only Claude uses it. The application never sends or parses it. Claude can repeat it in responses or thinking, which exposes it to anyone who can read them, including users. For that reason, seeing the reference attached to some text doesn't prove that the text is a real result.